# Sizing exercise: 24 requested subtasks, a cap of 20

Suppose a developer adapts Anthropic's Python orchestration mode example for the Claude API (`claude-opus-5-6`, effort `xhigh`). In this mode the model calls a Workflow tool that hands subtasks to parallel subagents. The developer keeps `MAX_CONCURRENT = 10` and picks 20 for `MAX_TOTAL_SUBTASKS`. The first constant limits how many subagents run at once (the PHP port is sequential and ignores it). The second limits how many subtasks one Workflow call may queue.

**Input.** The model sends `subtasks` as one string of 26 lines, two of them blank. `normalize_subtasks` tries `json.loads`, falls back to `splitlines()`, and keeps stripped, non-empty strings, leaving 24. A real array or a JSON-encoded array would have been accepted too, a string without newlines that is not JSON becomes a single task, and any non-list value yields `[]`.

**Cap.**

```python
subtasks = all_subtasks[:MAX_TOTAL_SUBTASKS]
dropped = len(all_subtasks) - len(subtasks)
```

Twenty run and four do not.

**Waves.** One `ThreadPoolExecutor(max_workers=MAX_CONCURRENT)` maps over the 20 subtasks, then over 20 verification prompts. Each verifier is told to attempt a refutation, re-derive the claims with bash, default to refuted when unsure, and call the `report_findings` tool with `refuted: <why>` or `confirmed: <why>` plus the deciding file:line or command output.

**Total.** The call can start up to 40 subagent conversations, ten at a time, fewer if the local result journal already holds some prompts. Fan-out multiplies token usage, so the mode suits work that justifies the cost.

**Output.** The tool result begins:

```
(note: 4 subtasks beyond MAX_TOTAL_SUBTASKS=20 were not run; rerun them in a follow-up Workflow call)
```

Twenty pairs follow, each an `[agent N: task]` result with its `[verify N]` verdict.